**The four daily update commands for the Claude Desktop offline package on Linux**

These commands update the offline package of Claude Desktop on third-party (3P) from your own apt repository, once that repository is in each device's apt sources:

```bash
dpkg --configure -a
apt-get update
apt-get install -y --only-upgrade -o DPkg::Lock::Timeout=600 -o APT::Keep-Downloaded-Packages=false claude-desktop
apt-get clean
```

Run them as root once a day, from a systemd timer or your management agent. Because every update needs administrator rights, this avoids a password prompt. Run all four even if one fails. They can succeed without updating anything while your repository is down, so monitor the version on each device.